To keep Claude oriented, a construction-tender monitor appends the list of open tabs to every tool reply it sends: clicks, failed clicks, and calls to its own `save_tender` tool alike. It also attaches fetched files as a block of some other type. Requests start failing with `invalid_request_error`.

In the browser use tool (`browser_toolset_20260801`), the tab list travels in a `browser_state` block, and the Claude API allows that block only where three conditions hold: the result answers a browser member call, the result is not `is_error: true`, and no other `browser_state` block is in it. That removes it from the failed clicks and from `save_tender`.

A member result may contain `text`, `image` and `browser_state` blocks and nothing else, so the attached files must go as well. A download is reported through `state_changes` inside `browser_state`, with `path` included only when another tool in the environment can read the file.